Nothing broke when a library's book-recommendation bot moved from Claude Opus 5.5 to Claude Fable 5.2, yet response times, spending and answers all shifted. Its requests never specified how deeply the model should think.

That omission is one cause. The `effort` parameter controls thinking depth, and the defaults differ: `medium` on Claude Opus 5.5 and `high` on Claude Fable 5.2. A request without `effort` therefore runs one level higher after the switch. It still succeeds, so no error flags the change, which appears only as different cost, latency and results. Set `effort` explicitly in every request to `claude-fable-5-2`. Then re-run an effort sweep, trying the levels against the bot's own evals, to choose the value to keep. Claude Fable 5.2 supports all five effort levels.